**Q: What jobs should I actually hand to Claude Code?**

Four kinds of work are a good match for Claude Code, the agentic coding tool. The first is feature building: describe what you need in plain English, and Claude writes the code, runs tests and creates commits. The second is debugging, where you paste in an error message and Claude analyzes your codebase to find and fix the problem. Third, when a codebase is new to you, you can ask how its parts work together. Finally, there are the tedious chores worth automating, such as clearing lint errors, resolving merge conflicts and writing release notes.